**Zoom Virtual Agent won't come up. What do I check first?**

Start with credentials and product access, which is step one of the Virtual Agent 5-Minute Runbook in the Zoom plugin (partner-built, in Anthropic's anthropics/knowledge-work-plugins repository on GitHub). That step has three confirmations.

First, the Virtual Agent license must be active. Second, the campaign or entry ID must exist and be published, so an ID that exists but has not been published does not pass this check. Third, the API key and the environment must both be correct, where the environment is `us01` or `eu01`. The runbook puts these items ahead of its browser, SDK lifecycle and native bridge checks.